## Matching upload paths between the SDK host and the browser container

An upload root located at `/task/uploads` on the machine running the Anthropic TypeScript SDK has to appear at `/task/uploads` in the browser's container as well. The reason is that the ready-made file check for the beta browser toolset (`browser_toolset_20260801`) evaluates paths on the SDK's machine. That check, passed as the `filePolicy` option, is `BetaNodeFilePolicy`, and its import path ends in `/toolsets/node`.

```ts
import { BetaNodeFilePolicy } from '@anthropic-ai/sdk/helpers/beta/toolsets/node';

const filePolicy = new BetaNodeFilePolicy({ uploadRoots: ['/task/uploads'] });
```